Kenji builds MCP servers for two clients and keeps their launch commands in a notes file, pasting one in each time he tests. He would like a saved list per client that he can add to and change.

The **Servers** screen, the entry point of the MCP Inspector web client, is that list. Each row shows a server's transport, its connection state, and a control that opens its per-server settings. Two launches make the list editable:

```bash
mcp-inspector --web
npx @modelcontextprotocol/inspector --catalog ./mcp.json
```

The first uses the default catalog, `~/.mcp-inspector/mcp.json`, which is seeded on first launch. The second, `--catalog <path>`, uses the named file and seeds it with the sample servers if it is missing. Kenji can give each client its own catalog path. Launching with `--config`, `--server-url` or a positional command gives a list he cannot edit.